A stream loop that keeps waiting on every `requires_action` idle can hang indefinitely with a self-hosted Claude Managed Agents sandbox. That happens when the session is idle for this reason although no tool call is left to answer, because the worker failed the work item it claimed. Recovery has three steps: report the problem, repair the host that runs the worker, and put the work back in the queue. The last step is done by passing `{ events: [{ type: 'user.interrupt' }] }` to `client.beta.sessions.events.send(session.id, ...)` in the TypeScript SDK.